A library consortium's catalog agents run on self-hosted Claude Managed Agents, and a systems librarian has just started their first automated review. She refreshes the console twice, sees no list of problems, and begins drafting a message that says the setup failed.

Nothing has failed if the **Risk detection** page shows **Check running**. Risk detection displays that status until the check ends, and a check can take several minutes. Once it finishes, the page has one row for each risk and agent, so an agent with two different risks appears twice. High risk comes first, which tells her where to start reading. From a row she can select a risk and then a session to see details. An error on the page is a different case, and Anthropic's risk detection troubleshooting guidance covers it.